Before letting Claude tidy the office computer and reorder supplies, a veterinary clinic's office manager asks what stops it from erasing a file or spending money unasked.

Anthropic's Claude Cowork product guide names two safeguards. First, Claude requires the user's permission to delete files. Second, Claude has strong guidance to require explicit confirmation in five situations:

- solving captchas
- making purchases or engaging in financial transactions
- handling sensitive data
- deleting files
- modifying system files

The guide words the two differently. It states permission for deletion as a requirement, and it describes the five-item list as "strong guidance" given to Claude. Deleting files appears in both safeguards. Her supply order falls under purchases, one of the situations that the second safeguard covers.